Claude for Manufacturing's custom-connector skill requires that a connector sign in through a dedicated integration user and never through someone's personal login. The skill gives two reasons. Access tied to a person stops working on the day that person changes roles or leaves, usually at the worst possible moment. It also cannot be revoked cleanly, because cutting it off locks the person out of everything else they use that same login for. The plugin is published by Anthropic in the claude-plugins-official repository.